Two numbers came back from an aquarium's check of its Claude connectors: one deployment's certificate has 12 days left, the other's has 50. The developer needs to know which result calls for action.

Both do, in different ways. In a Claude Enterprise MCP tunnel install on the setup token or "Your own CA" option, daily renewal signs a new server certificate when 30 days or less remain, so a working install's date stays about 30 days away or more.

Twelve days is closer than that, which signals that the certificate didn't renew. A date already in the past signals that it expired. Either case calls for troubleshooting now.

Fifty days doesn't prove that renewal works. The developer notes the date and checks again when it's under 30 days away. Each install of the tunnel stack gets its own check.